Two situations can prompt a developer to rethink how tools reach Claude. In one, the application has passed 20 specialized tools and their definitions make context usage a worry. In the other, the team ranks cost and latency optimization among its priorities. For either case, the Claude Cookbook recipe "Tool search with embeddings" (November 24, 2025) suggests considering tool search, where Claude discovers tools on demand through a single `tool_search` tool.